No message goes out in the user's name, and no calendar change happens without a request, when Claude posts morning prep notes or drafts a Friday recap on a schedule. Those posts are visible to the user alone. These limits describe meeting-prep and recap routines running in a direct message with Claude Tag.